Reviewing a colleague's pull request, Hamid sees the word `agent` nested inside `agent`, and `text` inside `text`. He suspects a copy-and-paste mistake and wants to know how the block should really be shaped.

The doubling is correct. The documented example of `anthropic_beta_deployment`, the Anthropic Terraform provider's resource for a configured instance of an agent, uses nested attributes:

```terraform
resource "anthropic_beta_deployment" "example_beta_deployment" {
  agent          = { agent = { id = "agent_011CZkYpogX7uDKUyvBTophP" } }
  environment_id = "env_011CZkZ9X2dpNyB7HsEFoRfW"
  initial_events = [
    {
      user_message = {
        content = [
          {
            text = { text = "Compile yesterday's orders into report.md." }
          },
        ]
      }
    },
  ]
  name = "Daily order report"
  schedule = {
    cron = {
      expression = "0 9 * * 1-5"
      timezone   = "America/Los_Angeles"
    }
  }
}
```

The agent's `id` sits in an inner `agent` object. Each initial event here wraps a `user_message`, whose `content` list holds a `text` block with its own `text` string. The schedule's `expression` and `timezone` go inside `cron`. The IDs, name and prompt are sample values that Hamid's colleague replaces with the team's own.